A software vendor wants one review queue for coding sessions and another for ordinary chat with Claude. Its developer hardcodes three product names and turns away everything else, and the administrator's connection test no longer gets an allow verdict.

Inference hooks, for Claude Enterprise organizations only, label each request sent to the AI security server (the endpoint returning allow or deny verdicts) with `source.application`, which names the Claude product. Common values are `claude-ai`, `claude-code`, and `cowork`. Connection tests and automatic circuit-breaker recovery checks use `config-test`.

The field is an open string, not a closed enum. New values may appear, and the server must not reject a request because it doesn't recognize one. The value is advisory, which suits queue routing. A Python lookup with a fallback handles it:

```python
QUEUES = {"claude-ai": "chat", "claude-code": "coding",
          "cowork": "cowork", "config-test": "tests"}
queue = QUEUES.get(frame["source"]["application"], "general")
```